Suppose a security subagent in an automated code review finds an authentication flaw that affects an architecture subagent's analysis. The finding reaches the second subagent only by way of the lead agent, which has to notice the dependency and pass the information along. Anthropic says that critical details often get lost or summarized away once several handoffs of this kind have occurred. This information bottleneck is one of the weaknesses it identifies in the orchestrator-subagent pattern.